**`This session's file or folder on the host is missing or didn't pass a safety check.`**

This error can appear when Claude Desktop tries to resume a saved session in an SSH remote session. `This session's file or folder on the host is missing or didn't pass a safety check.` is worked through in order. Start with the folder that the session ran in: check that it exists and that the SSH user can enter it. Then check that the session file exists under `~/.claude/projects`, and check its owner and mode.